**Round 2 under way, round 1 leading at 0.70**

Picture an eval hill-climb on a Claude-powered app (`/claude-api hillclimb`) that has reached its second round of changes. Every case runs twice, the best test score so far is 0.70 from round 1, and diffs are applied without a yes/no from the user before each run. Cases are divided into a train split and a test split. On disk, that situation is written like this:

```json
{"current_round": 2, "reps": 2, "approve_each_round": false,
 "best": {"round": 1, "test_score": 0.70},
 "train_ids": ["case_01", ...], "test_ids": [...]}
```

Rounds in `best` count from 0, the baseline. The file holding these keys is `_state.json`.